`LEAD_SYSTEM` and `HELPER_SYSTEM` are the system prompts for the lead agent and its helpers in the Claude Cookbook notebook "Multi-agent teams under latency pressure and budgets", written in Python. They describe roles, delegation and how to report, and neither mentions time. As a result, the stock prompts and the pressured prompts differ in exactly one place: the `TIME_MATTERS` sentence, which `run_team` appends to the lead's task and each helper's brief only when `latency_pressure=True`.

```python
time_matters = TIME_MATTERS if latency_pressure else ""
```